Ngozi's support console connects to an MCP server that is slow to start. The prompts that this server provides are missing from the console's command picker when a session opens, so she wrote a timer that rebuilds the picker after a fixed delay.

With Claude Code v2.1.281 or later, the TypeScript Agent SDK signals this moment directly. Claude Code emits `SDKCommandsChangedMessage` (`type: "system"`, `subtype: "commands_changed"`) when an MCP server's prompts join or leave the command list, for example when a server finishes connecting after the session starts. The `commands` array is the full updated list, so Ngozi replaces her cached list each time and drops the timer. The same handler covers prompts that leave the list.

```typescript
import { query } from "@anthropic-ai/claude-agent-sdk";

let picker: unknown[] = [];

for await (const message of query({ prompt: "Open the latest ticket" })) {
  if (message.type === "system" && message.subtype === "commands_changed") {
    picker = message.commands;
  }
}
```